To begin moving toward an AI-native engineering org, a leader can single out one workflow and test it: is it still serving its purpose, and if so, can it be automated? The workflow to choose is the noisiest one, which might be the costliest, the one the leader dreads, or one the team has no wish to do. This starting point was the main takeaway that Fiona Fung offered in her Code w/ Claude SF 2026 talk, given as Director of Engineering for Claude Code and Claude Cowork.